Enabling `workflows` on a Claude Managed Agents (beta) agent supplies a capability and nothing more: the agent becomes able to start workflow runs, which handle work with many pieces. The guidance about when to start one has to come from a line in the agent's `system` prompt, and dynamic workflows should not be turned on without that line. The line must carry a condition, since every agent in a run uses tokens. An example: "Start a workflow run only when the task covers hundreds of documents."